Claude Docs gives better results when a request states three things: what the doc is for, who will read it, and what it should cover. "A two-page launch brief for our sales team covering pricing, timing, and the top three customer questions" gets you further than "a launch brief." When the content lives somewhere specific, the request should also name the file or connected app that Claude should use.